`mcpWriteToolsAlwaysAllowEnabled` was added to third-party (3P) deployments of Claude Desktop in v19.9903.0 (2026-12-10). Set to `false`, it stops people from choosing "Always allow" outside Code for connector tools that aren't marked read-only. Approvals that people had already saved for those tools stop applying outside Code. Scheduled tasks are the exception, and saved approvals still apply in them.